**Q: There's a tool call waiting for my approval, and the session has just reached its budget. If I allow it now, will the server block it for being over the cap?**

No, it will run. In Claude Managed Agents (beta, header `managed-agents-2026-04-01`), a session with async tools still executes a call that you allow at the cap of its session budget.

The cap stops new calls, but it leaves existing work alone: scripts that are open, along with their open calls, can carry on. That work isn't free. It keeps adding to the session's list cost until it ends, so the cost can keep rising after the cap is reached. One exception: when the only calls running on a thread are MCP Tasks (long-running calls on an MCP server), the server cancels them.